**Q: I'm new to this. Am I right that the Zoom plugin's React video call sample holds off on drawing the call screen until the user has actually joined?**

Yes. The complete `VideoCall` example for `@zoom/videosdk-react` in the Zoom plugin checks three values from the `useSession` hook and returns early before it reaches the call UI. While the join is in progress (`isLoading`) it shows "Joining session...". If `isError` is true it prints the error's message. If the user isn't in a session it shows "Not in session".

```tsx
if (isLoading) {
  return <div className="loading">Joining session...</div>;
}

if (isError) {
  return <div className="error">Error: {error?.message}</div>;
}

if (!isInSession) {
  return <div>Not in session</div>;
}
```

The video grid and controls render only when none of those three conditions applies.